Customers of a moving company's inventory assistant see a spinner that says "retrying in a moment", and one afternoon the moment never ends. Each attempt gets another 429 `rate_limit_error` from the Claude API.

The retry loop assumes that every 429 is an ordinary rate limit. A 429 is also what the API returns when the organization reaches its usage tier's monthly spend cap, and that one behaves differently: it arrives without a `retry-after` header (the header that says how long to wait), and requests keep failing until access resumes.

To separate the two cases in code, check the error code. For a rate limit, wait as `retry-after` says when the header is present, otherwise back off, and keep a retry limit. For the spend cap, the assistant stops looping, tells customers that the feature is unavailable and alerts the team.